The `server_name` field on each `mcp_tool_use` block must be updated when an MCP connector server is renamed during a running Claude Sonnet 5.6 conversation, along with the name in `mcp_servers` and `tools`. SDKs spell it `serverName` (Java, PHP) or `ServerName` (C#, Go). Rewriting those blocks edits earlier turns, so send the `thinking-binding-controls-2026-08-01` beta header and keep this setting until the conversation ends:

```json
"thinking": {
  "type": "adaptive",
  "block_binding": { "prefix_mismatch_behavior": "drop_block" }
}
```

`"drop_block"` is a stopgap, since dropped thinking blocks can raise output tokens.